The tres-recon-gaps skill in the TRES Finance plugin for Claude Code sets defaults when it creates an auto gap-fill rule through `createReconciliationGapFillRule`. It pre-fills the rule name as `Auto gap-fill · <asset> · <wallet>`, which the user can edit. The `assetId` comes from `asset.key`. Both dates are ISO strings such as `"2026-04-07"`, and `endDate` defaults to 2 years from today.